**How to get a mixed-up 3x3 cube solved with the Cube Solver plugin**

These steps follow the Claude marketplace listing for Cube Solver, a plugin that helps solve a scrambled puzzle cube.

1. **Check that the puzzle fits.** The plugin's skill, cube-solver, is described as being for the 3x3 puzzle cube, "the toy with six colors that turns", when its owner wants it solved.

2. **Add the plugin.** The listing has an "Add to Claude" link. Along with the cube-solver skill, the plugin includes Pagespool for Dikcube, a connector that connects to api.pagespool.com.

3. **Choose how to describe the cube.** The cube-solver skill is meant to work from any of three kinds of input:
   - photos of the cube's six sides,
   - the colors typed out as text,
   - the turns that mixed the cube up.

   A person who noted the moves while scrambling can supply those moves. Someone who did not can photograph the sides or type the colors.

4. **Follow the sheet.** Claude makes a sheet on which every turn appears as a picture with a number and an arrow. Make the turns in numbered order.

5. **Compare the front every five turns.** The sheet shows how the front has to look after each group of five turns, so the cube in hand can be checked against it after turn 5, turn 10 and so on.